Services enabled, organization active, roles granted: a developer can have all of that in place and still lack one value needed to call Claude Models on Google Cloud (Anthropic managed). No caller is exempt from having it. The person who handled setup can find it in the Claude Console, opened from the Claude page in the Google Cloud console, and should copy it and share it with the team. The value is the workspace ID.